**Running Claude in Office without individual Claude accounts**

A company may want its staff to use Claude inside Office while no one holds a personal Claude account. That setup is possible when the company reaches Claude through an LLM gateway, Microsoft Foundry (the current name of Azure AI Foundry), Google Cloud Vertex AI, or Amazon Bedrock. Prompts go to whichever provider the company picks, Claude's replies come from that same provider, and the connection runs over the company's infrastructure. The product deployed this way is Claude for M365, Claude's Office add-ins.